**If I pause a deployment, I'd expect its list of upcoming runs in Terraform to go empty. Does it?**

It does not. For an `anthropic_beta_deployment` in the Anthropic Terraform provider, the read-only `schedule.cron.upcoming_runs_at` attribute lists up to 5 timestamps of upcoming cron occurrences. The list is non-empty for both active and paused deployments. For a paused one, the timestamps reflect what the schedule would do if the deployment were unpaused.

The list becomes empty once the deployment is archived, which is the state where `archived_at` is set. A populated `upcoming_runs_at` therefore does not by itself show that the deployment is active.